Amazon Bedrock and Claude Platform on AWS are two distinct platforms, and Claude Managed Agents memory stores (beta, memory that persists across sessions) follow different rules on each. On Amazon Bedrock, requests use the `managed-agents-2026-04-01` beta header, and the agent reaches a store through memory tools that the service runs. On Claude Platform on AWS, memory store calls use `agent-memory-2026-07-22`, and sessions on self-hosted environments can't attach stores.